Sizing an output limit only for the expected answer leaves out thinking. Claude Opus 5.6 charges its thinking against the limit whether or not that content comes back in the response. Claude Fable 5.2 and Claude Mythos 5.2 treat the limit as a hard cap shared by thinking and response text, and they need a large value at `high` effort and above. The limit in question is `max_tokens`, written `maxTokens` in Java and PHP and `MaxTokens` in C# and Go.